**Q: Our scheduled script tags support tickets with Claude, and the results land in a table that nobody opens until Monday. My manager wants it "optimized," so should I run `/claude-api latency-optimize` on it?**

That subcommand targets the wrong goal for this job. Latency optimization shortens a wait, and on this workload nobody is waiting, so shaving seconds off each Claude API call buys you nothing visible. The latency workflow would tell you the same thing once it saw that no person waits on the traffic, and it would send you elsewhere.

Two things fit better. The `/claude-api cost-optimize` subcommand works on cost instead of time, and Batch Processing is the Claude API feature to look at for traffic like yours. Save the latency work for the parts of your product where someone is waiting on a response.